Updating an existing federation rule in the Claude API is done with POST, and fetching that single rule is done with GET. The caller presents an OAuth access token that has the `org:admin` scope, as an Admin API key would not be accepted, and puts the rule's ID into `/v1/organizations/federation_rules/{federation_rule_id}`. These two calls are the Update Federation Rule and Get Federation Rule endpoints of the beta organization reference.